**Q: Why does the Claude for Manufacturing plugin go for such plain-looking reports? I half expected big banners and some color splash.**

The plainness is deliberate. The plugin's artifact style guide, `shared/artifact-style.md`, says decoration is not the point, because its HTML pages are operating tools for a plant. Its examples are a data quality report, a morning production report, a bad-actor ranking and a cost-basis sheet. For pages like these the guide holds that legible and defensible beats flashy, and it specifically rules out hero banners and marketing gradients. It sums up the target in one line: "A shop drawing, not a landing page."